Astronomer Data Agents supports 25+ warehouse backends, according to its listing in the Claude plugin marketplace. The listing names three of them as examples: Snowflake, BigQuery, and PostgreSQL. The plugin is a data engineering toolkit for Apache Airflow and Astronomer, and profiling warehouse tables is one of the tasks that its skills cover.